Claude Code, Anthropic's agentic coding environment, enters the Idea stage of Anthropic's Founder's Playbook once the founder has a validated hypothesis and a stress-tested solution concept. At that point it is used to generate a lightweight prototype, defined as "the minimum surface area needed to put your idea in front of a real human and get a genuine reaction." The guide notes that this is not yet a real-world product. It is a functional sample of the idea for use in customer and investor conversations.